`ServiceAccountTarget` is an object used with federation rules in the organization section of the Claude API. Its role is to bind to a fixed service account, and it identifies that service account by ID. It is a different object from `FederationRuleMatch`, which determines whether an incoming JWT (JSON Web Token) qualifies.